**Network traffic from plugin updates in Code sessions**

Requests to `downloads.claude.ai`, GitHub or `api.anthropic.com` from a device running Claude Desktop on third-party (3P) can come from Claude Code's automatic plugin updates. The first host serves Anthropic's official marketplace, GitHub is the fallback when that request fails, and the third supplies Anthropic's list of plugins. Claude Code also contacts each marketplace's own host using the user's Git credentials, plus any other host that a marketplace names for a plugin's files. Because all of this happens outside the sandbox, it isn't restricted by `allowedEgressHosts`.